**We're moving past a single worker and want one sandbox launched for each Claude Managed Agents session on our own infrastructure. We don't use Kubernetes, though. Is that a blocker?**

It isn't. Self-hosted sandboxes (in beta) offer three ways to run one sandbox per session, and only the first is the Kubernetes option:

1. The Helm chart, which launches sandboxes on Kubernetes.
2. A spawn script.
3. The SDK poller.

Without a cluster, look at the spawn script or the SDK poller. The underlying model is the same for all three: a `self_hosted` environment acts as a work queue, Anthropic enqueues each session that targets it as a work item, and the tool calls that Claude requests run in your infrastructure while Claude itself runs on Anthropic's side.